**Python call to archive an agent, and how to tell when it happened?**

Use `client.beta.agents.archive` with the agent's ID. In Claude Managed Agents (beta), the response sets `archived_at` to the timestamp of the archive:

```python
archived = client.beta.agents.archive(agent.id)

print(f"Archived at: {archived.archived_at.isoformat()}")
```

Other SDKs name the field in their own casing: `archivedAt` in Java and PHP, and `ArchivedAt` in C# and Go. Check the ID before running the call, because archiving can't be reversed. The agent turns read-only and new sessions can't reference it, though sessions that already exist keep running.